**What does a session resource ID look like?**

*I've got a pile of IDs in my logs from the Claude API's Managed Agents beta and can't tell which one is the resource ID. Also, are the dates Unix numbers or strings?*

In the example response for Get Session Resource, the ID starts with `sesrsc_`, so look for values shaped like `sesrsc_011CZkZCKr6eXym1gWMPdQiu`. The dates in that example are timestamp strings, not numbers:

```json
{
  "id": "sesrsc_011CZkZCKr6eXym1gWMPdQiu",
  "created_at": "2026-03-15T10:00:00Z",
  "updated_at": "2026-03-15T10:00:00Z"
}
```

Those three fields are excerpted from an example of a GitHub repository resource, fetched with `GET /v1/sessions/{session_id}/resources/{resource_id}`. Both `created_at` and `updated_at` carry the same format there.